`model`, in a `count_tokens` request to the Claude API, should repeat exactly the model ID of the inference request that follows, inference being the call in which the model generates a response. Claude token counts are model-specific. When inference will run on `claude-opus-5-6`, the Anthropic Python SDK call names that same ID:

```python
from anthropic import Anthropic

client = Anthropic()
resp = client.messages.count_tokens(
    model="claude-opus-5-6",
    messages=[{"role": "user", "content": "Draft a release announcement."}],
)
print(resp.input_tokens)
```